Staff at a museum audio-guide vendor already use Claude in an organization opened a year ago. The engineering manager can't decide whether to reuse it or start fresh when bringing employees under the safeguards that the vendor offers to museums, and she hopes to try one approach and switch later.

Both routes exist, but neither is a trial. For Enterprise Frontier Safeguards (EFS, in beta) on Claude Platform, a company either creates a new internal organization (the separate one for staff use of Claude) or links an existing one. Setup begins in the Verification Portal: she selects the organization that carries customers' traffic, then follows the steps on the **Enterprise Frontier Safeguards** card under **Programs**.

Whichever route she takes, the link between the two organizations can't be undone. From then on, only someone who is an admin of all the linked organizations can make changes in the portal.